`@modelcontextprotocol/sdk`, the MCP SDK v1, was deprecated as a peer dependency in version 0.3.340 of the Claude Agent SDK for TypeScript. The release note said that a 0.3.x release, 7 days or more after 0.3.340, replaces it with `@modelcontextprotocol/server` `^2.3.0`, the MCP SDK v2. Importing from `@modelcontextprotocol/sdk` in an app that does not declare the package was deprecated too. Such an app should add it to its own dependencies, because the release with the v2 peer removes it.